Priya maintains an internal catalog of the AI tools that her law firm's associates can install, and she needs to record where the Westlaw research skill for Claude lives and what it is allowed to run. The skill is `cocounsel-legal:deep-research`, version 0.1.0, the Westlaw Deep Research skill of the CoCounsel Legal external plugin. She finds it in the anthropics/claude-for-legal GitHub repository at `external_plugins/cocounsel-legal/skills/deep-research/SKILL.md`. The header of that file gives the details she needs:

```yaml
name: cocounsel-legal:deep-research
version: 0.1.0
allowed-tools:
  - mcp
  - Bash
```

Two tools are permitted: `mcp` and `Bash`. The skill reaches Westlaw Deep Research through MCP tool calls on the `cocounsel-legal` server, and it uses a Bash `sleep` to wait between status checks.